A wedding-speech helper on Claude Opus 4.6 tunes randomness for funnier drafts and grants the model a fixed allowance of reasoning tokens. Its request includes these fields, and the developer is preparing it for Claude Fable 5.2:

```json
{
  "temperature": 0.9,
  "top_p": 0.95,
  "top_k": 40,
  "thinking": {"type": "enabled", "budget_tokens": 4000}
}
```

All four must come out. Messages API code written for Claude Opus 4.6 or earlier removes `temperature`, `top_p` and `top_k`. It also removes manual extended thinking, the `budget_tokens` form, which returns a 400 error on Claude Fable 5.2.

An effort level takes the place of the budget. Adaptive thinking is always on for `claude-fable-5-2`: the model determines when and how much to think, and `effort` controls how deeply. Five levels are supported, with `high` as the default.